**Q: When I retrieve a spend limit increase request, do the people involved come back as bare IDs, or do I get names and emails too?**

They come back as objects with more than an ID, judging by Anthropic's example response for the Claude API's beta Get Spend Limit Increase Request endpoint. There, `actor` and `resolved_by` have the same shape:

```json
{
  "deleted": true,
  "email_address": "email_address",
  "name": "name",
  "type": "user_actor",
  "user_id": "user_01WxYzAbCdEfGhJkMnPqRsTu"
}
```

Each has `type` set to `"user_actor"`, a `user_id`, an `email_address`, a `name`, and `deleted`, which is a boolean. The email and name values above are placeholders. Note the exact key `email_address` when you map the fields.